Tomasz is building an internal dashboard where colleagues paste a skill ID to see its revisions. To catch typos, he wrote a check that accepts only IDs starting with `skill_01` and having a fixed number of characters, and he sized the database column to match.

That check rests on an assumption the Claude API does not guarantee. The List Skill Versions endpoint in the beta reference, `GET /v1/skills/{skill_id}/versions`, takes exactly one path parameter, `skill_id`. It is a string that uniquely identifies the skill, and its format and length may change over time. An ID like `skill_01JAbcdefghijklmnopqrstuvw` shows what one can look like, not a fixed pattern.

Tomasz should drop the pattern check, store the ID as a variable-length string, and place it into the request path unchanged.